Whether an LLM evaluation runs on a custom harness, on tau-bench, on inspect-ai or as a pytest-based suite, the same audit and sweep guidance can be applied to it. That breadth comes from advice written to be framework-agnostic. The skill offering it is eval-audit-and-sweep, published in Anthropic's anthropics/cwc-workshops repository, which states that it applies to any eval framework and cites those four as examples.